**Absent versus empty `Anthropic-Allowed-Tenant-Ids` header**

The `Anthropic-Allowed-Tenant-Ids` header activates a Claude for Government tenant restriction purely by being present on a request. A request with no such header at all is not restricted, which is the case for traffic that never passes through the agency's proxy, such as a device off the network. A header that is present but empty behaves differently: Claude for Government rejects that request with HTTP 400 and `tenant_restriction_header_invalid`.